**Porting an analytics export: what are the new paths?**

*I'm fairly new and was handed a job that dumps Claude Enterprise Analytics to CSV. It reads `actor.email` and loops over `summaries`. The ticket just says "support `2026-10-21`."*

Two reads need to change. In the per-user usage and cost reports, a user's email is at `actor.email_address` rather than `actor.email`. In activity summaries, the content sits under `data` rather than `summaries`.

On API version `2026-10-21` the responses no longer include either old field, and the API raises no error about it, so confirm the CSV columns are filled after your edit. Check the installed Anthropic SDK release too: newer SDK and `ant` CLI releases send this version by default.